A systems administrator at a university is trying to debug the Claude panel in Excel on a staff Mac. Safari's Develop menu shows only "No Inspectable Applications", and she needs to know what could cause that.

The debug command of Anthropic's claude-for-msft-365-install plugin gives two causes for this message when inspecting the Claude Office add-in.

The first is a missing macOS Developer Tools allowlist entry, known as gate 3. On Sonoma and later, she fixes it at System Settings → Privacy & Security → Developer Tools by toggling **Terminal** on.

The second is that the Office app wasn't fully quit before she ran the `defaults write` command that enables `OfficeWebAddinDeveloperExtras`. In that case, she kills the process and then relaunches Excel:

```bash
pkill -f "Microsoft Excel"
```

The add-in's task pane must also be open before Safari lists it.